A draft support email might attribute a feature to the wrong pricing tier, or leave one of the ticket's issues unanswered. In a hypothetical system that Anthropic describes, a checking agent catches such faults by comparing the reply with the knowledge base for accuracy, with brand guidelines for tone, and with the ticket for coverage of every issue. It then tells the drafting agent exactly what failed. Anthropic uses this customer-ticket example to show where the generator-verifier pattern works well.